**Prompt functionality in an MCP client**

Prompt functionality is the part of a Model Context Protocol (MCP) client that works with the prompts defined on an MCP server. It has two jobs. The first is listing every prompt the server makes available. The second is retrieving one specific prompt with variables interpolated into it, meaning that values supplied by the client are filled into the prompt text. In the Python client built in the Claude Academy course "Claude with Amazon Bedrock", these jobs are handled by a `list_prompts` method and a `get_prompt` method, and adding them is the final step of building the client.